**Q: Canopy: app-wide hotkeys and how to jump between pages?**

The build plan for Canopy, the JIRA-like app in Anthropic's archived `anthropics/riv2025-long-horizon-coding-agent-demo` repository, defines four global shortcuts. Cmd+K opens global search, Cmd+[ toggles the sidebar, C creates an issue when you are not in an input, and / focuses the filter input.

Navigation uses two keys pressed in sequence. G then B goes to the Board, G then L to the Backlog, G then R to the Roadmap, and G then S to Settings. Pressing the ? key displays the shortcuts reference in a modal.